"Give Maria five more hours," says the manager of a cleaning company, after learning that a weekend job was left off the timecards. Sending the number 5 to Gusto would be a mistake. According to the payroll-prep skill in Anthropic's small-business plugin, the values written with Gusto's `update_payroll` tool replace what is already there; they are not added to it. A delta, meaning only the difference, would overwrite Maria's hours with that small figure. The skill therefore tells Claude never to send a delta. Claude reads the payroll with `get_payroll`, computes the new total from the current value, and shows the owner both numbers, in this case "40 → 45". It then sends the total, 45, through `update_payroll`. The manager sees the old and new figures before the write takes place.